A biostatistician still has to review and validate the sample size before the study starts, and updated assumptions or regulatory feedback may change the final figure. That disclaimer accompanies citations of similar trials, each identified by its NCT number, and the name of the calculation software, for example nQuery, PASS, R or SAS PROC POWER. Anthropic's clinical-trial-protocol skill in the anthropics/healthcare repository requires all three in the last paragraph of Section 9.2.